**Q: Is renewing the MCP tunnel certificate an annual chore? Claude Enterprise, Compose install.**

It's far more frequent. The server certificate that the proxy (`mcp-proxy`) uses is valid for 90 days. The setup component's `renew-cert` subcommand replaces it once 30 days or less are left:

```bash
cd /path/to/mcp-tunnel && docker compose run --rm -T setup renew-cert --output=dir:/data --renew-before=720h
```

Put your deployment directory's path in it and schedule it to run every day. That applies to both the setup token option and the option where you supply your own certificate authority. The one exception is an install that uses your own server certificate: it has no setup component or renewal job, and you renew the certificate yourself before it expires.